What role was a worker given, and what task? These are separate questions in a Claude Managed Agents (beta) dynamic workflow run, where the agent's written plan starts threads, each a separate event stream for one worker. The task shows up as the opening input on the worker thread's own stream, so that stream is the one to open; the event type is `agent.thread_message_received`. The role reflects the workflow only if the workflow itself defined that agent, and in that case it is found in `system` on the thread's `agent`.